An internal-tools developer at a hotel group built a small Python catalog page for the company's Skills. Since an upgrade, the title column fails, and so does the code that looked up versions by a timestamp number.

Version 1.2.0 (2026-08-27) of the Anthropic Python SDK renamed the fields involved in the beta Skills namespace, `client.beta.skills`. `BetaSkill`, the Skill object, switched to `display_name` in place of `display_title`, and the keyword for `create()` changed the same way. `latest_version` became `latest_version_id`.

```python
from anthropic.types.beta import BetaSkill

def row(skill: BetaSkill):
    return skill.display_name, skill.latest_version_id
```

Versions changed more deeply. A `BetaSkillVersion` became addressed by its `id`, which has the form `skver_…`, and the Unix-timestamp `version` field was removed. His lookup code has to store and use the `skver_…` IDs.